Ten minutes before a morning standup, mobile developer Mehdi Kang needs to know which open bugs are his and what broke most since yesterday. He would like to type both questions the way he would say them aloud.

The Sentry plugin for Claude Code has a command for this, `/seer`. The user types `/seer` and follows it with a natural language query. The two example queries in the plugin's marketplace listing match what Mehdi needs:

```
/seer Show me unresolved issues assigned to me.
```

```
/seer What are the top errors in the last 24 hours?
```

The first asks for his unresolved assigned issues, and the second asks for the top errors of the past day. The plugin works by connecting to the user's Sentry environment, which is where the error data lives.